Calling Claude and managing a Claude organization are different jobs with different credentials. Developer API keys call Claude in one workspace or several within a Claude Console organization. A program whose job is administration, for example one that manages members, needs the other kind of credential: Admin API keys and tokens. These apply whether the organization being managed is a Claude Console organization or a Claude Enterprise organization.